A commercial cleaning company's coordinator holds one finished square post and a carousel, and needs sizes and caption edits for each place they will appear.

The repurposing matrix in the social-content-engine skill, from Anthropic's Small Business plugin, lists them. A 1080×1080 square feed post becomes a Story or Reels cover at 1080×1920 with a shorter, one-line caption and a sticker prompt. For the Facebook feed it becomes 1200×630 with the same message and hashtags dropped to 2. On LinkedIn it is 1200×627, reframed to the business outcome, with no hashtags. As a newsletter block it is 600×400 and serves as a section header with no CTA (call to action) of its own. Carousel slide 1 can become a standalone feed post at 1080×1080, but it must be self-contained and cannot assume slides 2 and later.